**Q: We send a JSON schema and wrap the Claude API call in try/except. If nothing throws, the JSON is complete, right?**

That assumption will let broken JSON through. Even with structured outputs, where a JSON schema is sent in `output_config`, Claude might stop before the JSON is complete, and the Claude API doesn't return an error when a reply gets cut off. With Claude Opus 5 (`claude-opus-5`), it is the finished reply that follows the schema; an unfinished one can look like this:

```
{
  "unit": "4B",
  "summary": "The pipe under the
```

Check `stop_reason` in the API response every time, before your app uses the JSON. That field tells you why Claude stopped: `end_turn` means it finished, and `max_tokens` means it reached your request's limit. Keep the error handling too, since API errors such as rate limit errors still need it.